**A page-by-page tour of the earnings update report**

Anthropic's anthropics/financial-services repository on GitHub contains an equity-research earnings command that fixes the layout of the report Claude writes after a company's quarterly results. The target length is 8-12 pages and 3,000-5,000 words.

**Page 1** is the summary. The template opens with a title such as "[Company] Q3 2024 Earnings Update" and a line giving the rating along with the new and previous price target:

```
Rating: BUY | Price Target: $XXX (from $XXX)
```

Below that line come the key takeaways and a results snapshot. The snapshot is a table with columns for metric, actual, consensus and beat/miss, and rows for revenue, EPS (earnings per share) and gross margin. The gross margin gap is written in basis points, as in the placeholder `+XXbps`.

**Pages 2-3** hold the detailed results analysis.

**Pages 4-5** deal with key metrics and guidance.

**Pages 6-7** present the updated investment thesis. They address what has changed, the risks and catalysts, and the investment recommendation.

**Pages 8-10** turn to valuation and estimates. An updated DCF (discounted cash flow model) or comps (comparable-company analysis) appears here only if material. These pages also justify the price target and include scenario analysis.

A **sources section** with clickable hyperlinks closes the report. The template lists the earnings release, the Form 10-Q with its EDGAR link, the earnings call transcript, and consensus estimates cited to Bloomberg as of a stated date.

According to the repository's README, such work product is a draft staged for sign-off by a qualified professional.